### A week of prompt rewrites and Claude still overthinks

*I've tried a dozen phrasings in my system prompt to shorten the reasoning. I never touched any API setting because I figured prompting was the real control.*

You started at step two. For adaptive thinking on the Claude API, where Claude determines per request whether to think and how much, effort is the main control. Each effort level (`low`, `medium`, `high`, `xhigh` or `max`) changes how often Claude thinks and how deeply, so choose the level first. Prompt guidance comes afterward, for when Claude still thinks too little or too much at the level that you chose. At that point, a system prompt line steers every turn, and a sentence at the end of a user message steers one.